"What AI assisted with" is one of the five elements of an AI diligence statement, the written acknowledgment of AI's role in a piece of work. This element names the specific tasks given to Claude or another tool, such as drafting, research synthesis, data analysis, editing, or formatting. Vague wording like "AI contributed to this work" should be avoided because it tells the reader nothing useful.